**What's the idiomatic way to branch on event kind when consuming a Managed Agents stream with the Anthropic Java SDK?**

Each event has `is...()` methods that test its kind and `as...()` accessors that return the typed contents. Test first, then read. The checks include `isAgentMessage()`, `isAgentToolUse()`, `isAgentMcpToolUse()`, `isSessionStatusIdle()`, `isSessionError()` and `isSessionStatusTerminated()`. The accessors include `asAgentMessage()`, `asAgentToolUse()`, `asAgentMcpToolUse()` and `asSessionStatusIdle()`.

```java
for (var event : stream) { // direct iteration needs Java SDK 3.3.0+
    if (event.isAgentMessage()) {
        var message = event.asAgentMessage();
    } else if (event.isAgentToolUse()) {
        System.out.println(event.asAgentToolUse().name());
    } else if (event.isAgentMcpToolUse()) {
        var call = event.asAgentMcpToolUse();
    } else if (event.isSessionStatusIdle()) {
        var reason = event.asSessionStatusIdle().stopReason();
    } else if (event.isSessionError()) {
        System.out.println("[Error]");
    } else if (event.isSessionStatusTerminated()) {
        break;
    }
}
```

`stream` is the result of `client.beta().sessions().events().streamStreaming(session.id())`. The sketch shows only the branching; a full loop also answers paused tool calls and exits on idle events whose stop reason is not `requires_action`.